An inquiry saying "our unit failed and we open tomorrow" goes to a human immediately even if it only marginally matches the work the business takes on. How quickly a person sees a lead depends on its urgency, whereas the content of the reply depends on its fit. That is why such a message lands in the Hot bucket under the rule that urgency outranks fit for routing, one of the sorting rules in the speed-to-lead skill of Anthropic's Small Business plugin.